Teams that reach Claude through the Claude API, through Claude Platform on AWS, or through Claude Models on Google Cloud (Anthropic managed) can all have traces of their Messages API requests and Managed Agents sessions sent to an observability platform. On every one of these platforms the capability is stable rather than beta. The feature in question is Claude Platform's OpenTelemetry export.